Getting from one of Claude's place suggestions to actual directions on an iPhone takes two steps: tap a suggested place to read more about it, then select it to open Apple Maps for turn-by-turn navigation. Both steps happen on the interactive map that the Claude iOS app can show when Claude recommends locations. Note that Team and Enterprise members currently lack the location tool, the feature through which Claude learns where the device is.